While scoping an invoice-chasing agent, a freelance-platform founder keeps thinking of extras and worries they will be forgotten once told "not yet". The launch-your-agent skill for Claude Code (anthropics/launch-your-agent) has a place for them. Whenever something doesn't belong in v0, the first version of the Claude Managed Agents build, the skill tells Claude to write it to NEXT-DIRECTIONS.md in the moment, recording what it is, why it was deferred and how to do it. Each item is slotted into a numbered version, v1, v2 and so on, so the file reads as planned releases and "not yet" always comes with "here's exactly how, in v1". Deferrals are also tagged as not-possible, needs-credential or out-of-scope, which tells her whether an idea is blocked, waiting on access or simply outside this version.